Computer use, the Claude Desktop Code tab feature that lets Claude open apps and control your screen, is available on macOS and Windows for Pro, Max, and Ultra plans. For Team and Enterprise plans it is in public beta. On a Mac it requires macOS 14 or later. The Claude Desktop app must be running for computer use to work.